When `claude-fable-5-2` declines on policy grounds and `claude-opus-4-8` carries on, a Python application may want to show where control changed hands. With the Claude API's beta `fallbacks` parameter set, that information arrives in the response content:

```python
switches = [
    (block.from_.model, block.to.model)
    for block in response.content
    if block.type == "fallback"
]
for declined, continued in switches:
    print(f"{declined} declined; {continued} continued")
```

Every model that ran and declined in this turn contributes one entry, a `fallback` block. An empty list does not prove that the original model answered, because sticky turns include none of these blocks.